**Force-enabling a plugin does not lock its hooks**

A plugin that an organization's managed settings force-enable in Claude Code can still have its hooks changed by the developer using the machine. That is possible whenever the plugin runs from a copy in the developer's own `~/.claude/plugins` directory. Every plugin that comes from a remote marketplace runs from there. An administrator who uses `allowManagedHooksOnly` and delivers hooks through a force-enabled plugin from a remote marketplace should therefore treat those hooks as editable by developers.